**Q: Our repo's Steward setting is on Manual. I figured that once Dependabot is listed, commenting `@claude steward` on its PRs would be enough. Right?**

No. For Claude Code's PR Steward to start on a listed bot's pull requests, whether by itself or because someone asks, the repository's **Steward** option must be **On** or **On (including drafts)**. A listed bot is one named in `bot_authors` in `.claude/skills/steward/SKILL.md`.

To change the option, go to **Organization settings > Claude Ship** and click **Edit** beside the repository. This takes the Owner role or the Claude Ship Admin permission.

Expect a wider effect than bots alone. With either option, PR Steward also starts by itself on eligible pull requests that people open in that repository.